**Workspace by workspace, or everyone at once?**

If your own encryption key gets attached to a chosen workspace after being listed and verified at the organization level, you are on Claude Platform. If a single key covers the full organization, with no second key allowed, you are on Claude Enterprise. Both arrangements belong to the feature called customer-managed encryption keys (CMEK). Neither attaching a key to a Platform workspace nor adding one to an Enterprise organization can be reversed.